**Q: A colleague told me that dropping `transcripts_storage` always gets an attach through. Mine still failed. What now?**

We use customer-owned storage with Enterprise Frontier Safeguards on Claude Platform. After our bucket was refused for transcripts, I resent the Admin API attach request without that field and got `transcripts_storage_required`.

**A:** Your colleague described a workaround that holds only when Anthropic accepts the shorter request, and here it didn't. With `transcripts_storage_required` you have two ways forward. One is to attach a bucket that can receive Transcripts and Safety Cases. The other is to contact your Anthropic account team. Enterprise Frontier Safeguards is in beta.